A freelance programmer, Tomás, began a Zoom chat integration for a dental group and assumed he could decide later whether messages would come from a person or from a bot. He wonders whether postponing the choice is safe.

According to the `build-zoom-team-chat-app` skill in the Zoom plugin for Claude, it is not. Zoom Team Chat has two integration types, and they are not interchangeable:

| | Team Chat API (user type) | Chatbot API (bot type) |
|---|---|---|
| Sends as | A real authenticated user | The bot identity |
| Auth | User OAuth (`authorization_code`) | Client Credentials (`client_credentials`) |
| Endpoint family | `/v2/chat/users/...` | `/v2/im/chat/messages` |

The skill warns that if the wrong type is chosen early, the auth, scopes and endpoints all mismatch and the implementation fails. Tomás should therefore ask the dental group who the sender should be before he writes any authentication code.